`find_one_by` is the optional nested filter of the `anthropic_skill` data source in the Anthropic Terraform provider, which is in public beta. It contains a single optional attribute, `source`, a String that filters skills by where they come from. When `source` is provided, only skills from that source are returned. The value `"custom"` returns only user-created skills, and `"anthropic"` returns only Anthropic-created skills.

```hcl
data "anthropic_skill" "mine" {
  find_one_by = {
    source = "custom"
  }
}
```